Steps of the Claude Enterprise admin setup checklist, such as `verify_domain` and `enable_sso`, can be handed to a teammate. The teammate can be an existing member of the organization or an email address that has not yet joined, and handing over a step supersedes whatever delegation that step had before. The Claude Compliance API logs the handover in its activity feed (`GET /v1/compliance/activities`), putting the step's name in the `step` field of an activity typed `admin_setup_checklist_step_delegated`.